**Q: We'd like to launch an AI feature soon, and policy-monitor from the ai-governance-legal plugin found a gap in our AI policy. Do we have to hold the launch until the policy is fixed?**

That depends on the severity of the gap. In direct query mode, where you describe a proposed practice and the policy-monitor skill checks it against your AI policy, the report ends with a timing recommendation.

For a REQUIRED gap, the wording is: "Policy update should happen before this practice goes live — or immediately if it's already running." REQUIRED covers cases such as a policy commitment that practice contradicts.

For an ADVISABLE gap, where the policy is silent but not in conflict, the wording is: "Can proceed; update at next policy refresh." The plugin treats its output as a draft for attorney review, so a lawyer makes the decision.